User profiles, the Claude Platform records that attribute Claude API requests to individual end customers, are required in two cases. One is end customers who get zero data retention (ZDR) from the platform on certain models. The other is end customers who use an Anthropic program, such as the Cyber Verification Program, through the platform. For remaining end customers, profiles are required if Anthropic has told the platform that it must use them.